A startup has two products: a chat widget that calls the Messages API, and a research agent built on Managed Agents. The widget already recovers from declined questions by having the API pass them to another model, and the team hopes to switch on the same behavior for the agent.

That behavior is server-side fallback, a beta feature that retries a refused request on a fallback model within one API call. It is available only on the Messages API. The widget can keep using it by setting `fallbacks` and sending the beta `server-side-fallback-2026-07-01` with each request.

The research agent can't use it, because server-side fallback doesn't apply to Managed Agents. When a turn is refused there, the team handles that refused turn separately, so the two products need different handling for refusals.